Beta headers are how the Claude API opens experimental features and new model capabilities to developers ahead of their inclusion in the standard API. Claude Managed Agents has one: `managed-agents-2026-04-01`. As an example, web domain restrictions, which limit the sites that `web_search` and `web_fetch` reach through `allowed_domains` or `blocked_domains`, are in Beta in Managed Agents and require that header.